For its Shakespeare season, a public library's reading club wants a plot summary of each play on its website. The volunteer developer has copied the same Rust block once per play, changing only the title, and would like one submission with no repetition.

The Message Batches API on Claude Platform accepts several requests at once. With the Anthropic Rust SDK, she can list `(id, prompt)` pairs in an array, map each pair to a `BatchCreateRequest`, and give the mapped array to `create`:

```rust
let requests = [("request-1", "Summarize Hamlet"), ("request-2", "Summarize Macbeth")].map(|(id, prompt)| {
    let params = BatchCreateRequestParams::builder()
        .model("claude-opus-5-6")
        .messages([MessageParam::user(prompt)])
        .max_tokens(16000)
        .build();
    BatchCreateRequest::builder().custom_id(id).params(params).build()
});
let batch = client.messages().batches().create(requests).await?;
```

Adding another play means adding another pair. The id in each pair becomes the `custom_id` that identifies its result later.